# Before and after: four edits that bring compaction to a Claude research assistant

A TypeScript research assistant built on `@anthropic-ai/sdk` holds sessions that last all day. Its author wants compaction, the beta Claude API feature that summarizes earlier context server-side once input tokens reach a trigger (150K by default). The assistant runs on `claude-opus-5-6`, which qualifies: the supported models are Fable / Mythos 5/5.1/5.2, Opus 4.6+, and Sonnet 4.6+.

| Edit | Before | After |
|---|---|---|
| 1. Namespace | `client.messages.create` | `client.beta.messages.create` |
| 2. Request fields | none | `betas` and `context_management` |
| 3. Types | `Anthropic.MessageParam[]` | `Anthropic.Beta.BetaMessageParam[]` |
| 4. Stored reply | the text only | the whole `response.content` |

The finished function:

```typescript
import Anthropic from "@anthropic-ai/sdk";

const client = new Anthropic();
const messages: Anthropic.Beta.BetaMessageParam[] = [];

async function ask(question: string): Promise<string> {
  messages.push({ role: "user", content: question });

  const response = await client.beta.messages.create({
    betas: ["compact-2026-01-12"],
    model: "claude-opus-5-6",
    max_tokens: 16000,
    messages,
    context_management: {
      edits: [{ type: "compact_20260112" }],
    },
  });

  messages.push({ role: "assistant", content: response.content });

  const textBlock = response.content.find(
    (b): b is Anthropic.Beta.BetaTextBlock => b.type === "text",
  );
  return textBlock?.text ?? "";
}
```

Edit 2 involves two similar strings that are spelled differently. The beta flag is `compact-2026-01-12`, with hyphens, while the edit type is `compact_20260112`, with an underscore.

Edit 4 changes what the history holds. When compaction runs, the API returns a `compaction` block, and subsequent requests must pass that block back. Saving only the text would leave it out.

What is stored and what is displayed now differ. The history receives every block, while the caller receives one string. A type guard narrows the block to `Anthropic.Beta.BetaTextBlock`, and `?? ""` covers a response without a text block.